Getting a plugin onto every engineer's copy of Claude Code, with its hooks still firing while `allowManagedHooksOnly` shuts off user, project, and local hooks, depends on two entries in the managed settings file. Registration of the marketplace on each machine comes from `extraKnownMarketplaces`. The choice of plugins to install and enable from that marketplace comes from `enabledPlugins`. Listing the marketplace as approved is not a substitute for either. That approval list, `strictKnownMarketplaces`, with a value such as `[{ "source": "github", "repo": "example-corp/approved-plugins" }]`, limits what can be installed and registers nothing.